**`unix:uid` and `unix:path` selectors**

`unix:uid` and `unix:path` are host-level SPIRE selectors, used in registration entries for workloads outside Kubernetes, including those that reach the Claude API through Workload Identity Federation. An example is `unix:uid:1000`. The `unix:path` selector is available as well, on one condition: the SPIRE Agent's unix workload attestor configuration must contain the setting below.

```text
discover_workload_path = true
```